**`threads.list` followed by `threads.events.stream` (Python SDK, Claude Managed Agents beta)**

`client.beta.sessions.threads.list` returns a session's threads, and `client.beta.sessions.threads.events.stream` opens the event stream of one of them. Chained together, they preview a subagent: `next()` picks the first thread with a non-null `parent_thread_id`, which marks a child thread, and its ID goes to the stream call along with `session_id` and the `event_deltas` opt-in. The snippet assumes an existing `client` and multiagent `session`.

```python
child_thread = next(
    thread
    for thread in client.beta.sessions.threads.list(session.id)
    if thread.parent_thread_id is not None
)

with client.beta.sessions.threads.events.stream(
    child_thread.id,
    session_id=session.id,
    event_deltas=["agent.message"],
) as stream:
    for event in stream:
        print(event.type)
        if event.type == "session.thread_status_idle":
            break
```